The "Connectors" list in Claude for Outlook, opened from the + button at the message box, lets a user switch off a connector such as Microsoft 365. Once it is off, the add-in no longer offers that connector's tools to Claude on the device, and it refuses any call Claude still makes to the connector. What it does not do is forget the connector's "Always allow" choice, which lets Claude act without asking each time. That choice applies again as soon as someone switches the connector back on.